Dev manages operations at a small architecture studio on Claude Team, and his friend does similar work at a large firm on Claude Enterprise. Over lunch they compared notes on when each workplace got the version of Claude where quick questions and big delegated jobs live together.

That version is the unified experience, which merges chat with Claude Cowork, previously a separate place for bigger work. Anthropic announced it on September 16, 2026, starting with Pro, Max, and Ultra plans, and later added two dated updates to the announcement. The October 23 update said the unified experience was generally available for Claude Enterprise. The November 12 update said the same for Claude Team. The friend's Enterprise plan therefore reached general availability first, and Dev's Team plan followed on November 12.